**Q: I have an `mcp_tool` hook in Claude Code. The MCP server dropped its connection and the action behind the hook got blocked. Can I let it through instead?**

Yes. The blocking came from Claude Code 2.1.353 (December 18, 2026), which changed `mcp_tool` hooks to block the action they guard when their server's connection or session is lost. This happens in some cases, not on every loss.

To let the action go ahead anyway, set this on the hook itself:

```json
"onFailure": "continue"
```

With that value, the guarded action proceeds even though the hook's server connection or session was lost. Leave it off if you would rather have the action blocked in those cases.